While reviewing a colleague's change to the Anthropic SDK for Go, an engineer finds new code that inspects what the API returned "to give a nicer error." She needs to decide whether to object.

`REVIEW.md` in anthropics/anthropic-sdk-go reports as Important a new runtime check of an API response, including a model's tool input, or a new runtime type check of input the caller's types cover, where the code could go on without it. A clearer error for a value that would fail anyway is not a reason, and neither is being more idiomatic or more robust.

Four cases are exempt: a null check on an optional value; a value that decides a security or permission question; a tool runner parsing a model's tool input into the tool's declared type; and reading into an error body that may not be an object, where that read would otherwise throw, with the fields read still passing through as-is.